"Task has expired" is one of two compliant replies for an expired task in SEP-1686, the Model Context Protocol Tasks proposal created 2025-10-20 (experimental tasks in the `2025-11-25` specification). Receivers, which hold the tasks, are not obligated to keep task metadata indefinitely, so one that has purged the task may answer "Task not found" instead. Both use JSON-RPC code `-32602`.

```json
{
  "jsonrpc": "2.0",
  "id": 71,
  "error": {
    "code": -32602,
    "message": "Failed to retrieve task: Task has expired"
  }
}
```